The `Thinking` field of `MessageNewParams` in the Anthropic Go SDK can stay unset for Claude Opus 5.6, Claude Sonnet 5.6 and Claude Opus 5.5, since thinking is always on for these three Claude API models. Omitting it is equivalent to sending the adaptive union, `anthropic.ThinkingConfigParamUnion` with `OfAdaptive` set, under which Claude decides when and how much to reason.

```go
params := anthropic.MessageNewParams{
    Model:     "claude-opus-5-6",
    MaxTokens: 16000,
    Messages: []anthropic.MessageParam{
        anthropic.NewUserMessage(anthropic.NewTextBlock("How many r's in strawberry?")),
    },
}
```